The opt-in controls for preserved thinking have per-platform availability. Preserved thinking is the Claude API check that ties a `thinking` block to its conversation and model, on models such as Claude Mythos 5.1 and Claude Fable 5.2. A developer has to confirm availability of the controls for the platform that the integration runs on. The defaults for mismatch handling also differ by model and by surface, and an unset field can mean that the check is recorded but not applied.